**Context management in the Anthropic Java SDK: 2.8.0 and 2.10.0**

Anthropic Java SDK 2.8.0 (2025-09-29) added support for Claude Sonnet 4.5 and for context management features, and it exposed a sleeper option on the client. Version 2.10.0 (2025-10-29) extended context management with the ability to clear thinking. That later version also added support for Agent Skills.